Moments after a job finishes, the notes folder of a solar-installation quoting agent is gone from the server. The developer, who had seen roof measurements in it a minute earlier, considers adding a backup step at the end of every job.

The disappearance is normal teardown for memory stores in a self-hosted Claude Managed Agents session. When the session ends normally, the SDK worker `EnvironmentWorker` (Python, TypeScript or Go) does three things in order: it runs a final sync, it flushes pending uploads for up to 30 s, and it deletes the store directories under `/mnt/memory/`. Uploaded measurements live in the store on Anthropic's side, and the next session that attaches the store downloads them.

A worker that is killed runs none of this teardown, so stop workers gracefully. The feature is absent from Claude Platform on AWS and Claude Models on Google Cloud (Anthropic managed).